**Telling your own `scroll` tool from the desktop one**

A request to the Claude API can declare a custom tool named `scroll` next to the desktop action of the same name, so the name alone can't route a call safely. Future toolset versions can also bring new members. The desktop call is the `tool_use` block that carries `"toolset_name": "computer"`:

```json
{
  "type": "tool_use",
  "id": "toolu_01Yc5h8UmZ2xNv4qA7bP9fRd",
  "name": "scroll",
  "toolset_name": "computer",
  "input": { "scroll_direction": "down", "scroll_amount": 3 }
}
```

Route on the (`toolset_name`, `name`) pair. In `computer_toolset_20260801`, each of the 17 actions is a member tool identified by `name`, and `input` contains no `action` field.